Where does an identity token go if it isn't an API key? The author of a Python catalog-description writer for a furniture shop is fetching one from Idira Secure Workload Access (SWA) and needs the Claude client to use it.

In the Anthropic Python SDK, Workload Identity Federation takes a `WorkloadIdentityCredentials` object through `credentials`. Its `identity_token_provider` is a function returning the JWT-SVID (SWA's short-lived token) as a string. Pass the function itself, since the SDK calls it each time it needs a new access token.

```python
import os
import anthropic
from anthropic import WorkloadIdentityCredentials
from spiffe import JwtSource  # pip install spiffe

jwt_source = JwtSource()  # uses SPIFFE_ENDPOINT_SOCKET


def fetch_jwt_svid() -> str:
    return jwt_source.fetch_svid(audience={"https://api.anthropic.com"}).token


client = anthropic.Anthropic(
    credentials=WorkloadIdentityCredentials(
        identity_token_provider=fetch_jwt_svid,
        federation_rule_id=os.environ["ANTHROPIC_FEDERATION_RULE_ID"],
        organization_id=os.environ["ANTHROPIC_ORGANIZATION_ID"],
        service_account_id=os.environ["ANTHROPIC_SERVICE_ACCOUNT_ID"],
        workspace_id=os.environ.get("ANTHROPIC_WORKSPACE_ID"),
    ),
)
```

The federation rule must match the workload's own SPIFFE ID.